A session in a Claude Code self-hosted environment that is blocked from spawning stays that way until its user sends a new message or an Owner clicks **Retry** in the environment's **Activity** tab. Two outcomes of the provisioning script lead there. A status of 2 or higher blocks the session as a non-retryable failure. A status of 1, or a run that outlasts `--hook-timeout`, makes the session back off and be offered again, with the block arriving after 10 consecutive failed requests. Status 0 reports a submitted workload. These rules are the `spawn-runner` hook's exit-code contract (Team and Enterprise public beta).